**Q: I figured rmcp already rejects tool results that break the tool's output schema, so I skipped validation in my Rust client. Was that safe?**

No, that check is missing from your client. `rmcp`, the Rust SDK for the Model Context Protocol (MCP), does not validate tool results against a tool's `outputSchema`, although the MCP specification asks clients to validate `structuredContent` against it.

The Rust client in MCP's client tutorial (`rmcp` 3.4) fills the gap with the `jsonschema` crate. It stores one compiled `jsonschema::Validator` per tool that declares a schema, keyed by tool name:

```rust
output_schemas: HashMap<String, Validator>,
```

The validators are compiled when the client connects and lists the server's tools. After that, the client checks each successful result on its own, while error results are exempt.